A robotics club keeps agents named "helper-v1", "helper-v2" and "helper-v2-final", because a member creates a fresh one whenever the prompt needs a change, afraid of overwriting what worked. Now the helper should also start writing tests.

Claude Managed Agents makes those copies unnecessary. An agent is immutable per version, so an update never alters an existing version. An update that changes the agent produces a new version instead. In the Ruby SDK the call takes the agent ID, the `version:`, and the changed field:

```ruby
updated_agent = client.beta.agents.update(
  agent.id,
  version: agent.version,
  system_: "You are a helpful coding agent. Always write tests."
)
puts "New version: #{updated_agent.version}"
```

The return value is the updated agent, and its `version` field holds the new version. The prompt keyword is `system_:`, spelled with a trailing underscore in Ruby to avoid shadowing `Kernel#system`.